Is there a header to add before calling Claude Managed Agents (beta) from C#? There isn't one to add manually, since the SDK's Managed Agents methods send it themselves. Finding the right `using` line is just as mechanical: take the resource name from the call path and append it to `Anthropic.Models.Beta`. Vault types come from `Anthropic.Models.Beta.Vaults`, agent types from `Anthropic.Models.Beta.Agents`, and environment types from `Anthropic.Models.Beta.Environments`. The methods themselves are reached through `client.Beta`.